Whether a user of Claude Desktop on 3P (third-party mode) has to approve the organization's Auto mode rules depends on how they arrive. Three routes need no approval: an MDM profile, the local configuration file and the Enterprise Admin Console. Rules returned by a bootstrap server wait for the user's approval before they apply, unless machine-scoped device management set the address of that server, and `trustBootstrapDelivery` overrides this default. This behavior comes from the consent-required label on the key that holds those rules, `autoModeRules`, available since version 6.28899.2.